**`triage.py`, `report.py`, `land.py` and `earlier.py` in pr-review-crew**

`triage.py` sets the risk tier of a pull request and how many people approve it, in the pr-review-crew quickstart from anthropics/claude-quickstarts. The README lists `report.py`, `land.py` and `earlier.py` together on one line, covering the comment and `report.json`, how fixes go out, and what a later push carries over. The comment is the single one the crew of Claude agents leaves on a pull request, and `report.json` records every finding and why it stood or not.